**Block the write methods or allow the read ones? Limiting a host in Claude Tag**

*Claude should be able to fetch pages from our wiki host and do nothing else. Which direction is right?*

Use an allow entry that names the host and lists the methods you want. That's how the Claude Tag API (beta, Claude Enterprise organizations only) lets only some methods through:

```json
{
  "match": {"hosts": ["wiki.example.com"], "methods": ["GET", "HEAD"]},
  "action": {"type": "allow"}
}
```

Blocking the write methods leaves a gap, because a block entry stops only the methods that it lists, and one such as `PROPFIND` isn't among the accepted values.

The allow approach has an exception too. A request with another method still goes through if a credential or another allow entry matches it, so review those for the same host.